**Choosing between the side panel and full screen for an MCP App in Claude**

An MCP App is an interactive interface that appears inside a Claude conversation. When an inline card or carousel is too small for the task, two larger placements remain: a side panel beside the conversation, and full screen.

Pick the side panel when the conversation and the app need to stay in view together. On web and desktop, the panel holds the app open next to the chat, so a user can keep typing while watching the app update. That arrangement suits:

- documents, boards, and maps that the user and Claude work on together
- results the user looks back at while asking follow-up questions
- editors and previews that change as the conversation continues

Pick full screen when the interaction is complex enough to deserve an immersive interface. Data visualizations and dashboards, detailed analysis tools, document editing, content that benefits from focused attention, and rich tasks that outgrow inline space all belong there.

Two conditions shape the choice. First, the side panel is not available in every organization or conversation, so an app cannot count on it. Second, the two placements are linked. When a click or key press in the app sends a fullscreen request, Claude opens the side panel wherever one exists, and the user moves on to full screen from inside the panel. Where there is no side panel, the same request opens the app full screen, provided Claude offers that mode. A dashboard designed for full screen may therefore first appear in the panel, and a shared map designed for the panel may open full screen instead.